A developer runs a contract-summarizing tool for a property management firm. The backend has called `claude-opus-4-5-20251101` on the Claude API for months, and she wants to know how long she can leave that setting alone.

Her deadline is January 22, 2027. Anthropic deprecated Claude Opus 4.5 on November 23, 2026, which means the model still works but is no longer recommended and has a retirement date. Once it is retired, requests to it fail, and the Messages API on the Claude API returns a 404 `not_found_error`.

The recommended replacement for Claude Opus 4.5 is `claude-opus-5-6` or `claude-opus-5-5`. She should change the model ID in her backend to one of those two and test the summaries against it well before January 22, 2027.